# Release Diary: One Plugin from First Upload to Promotion

*Kept by an engineer who publishes a plugin to a Claude Enterprise organization through the Plugins API.*

**Day 1.** The plugin did not exist yet, so the first upload went to `POST /v1/organizations/plugins`. It then showed up in `GET /v1/organizations/plugins`, the organization's plugin list.

**Day 9.** The second build belonged to the same plugin, so the target changed to `POST /v1/organizations/plugins/{plugin_id}/versions`. A `GET` on that path returned the version history.

**Day 10.** Our reviewer wanted the files themselves. `GET /v1/organizations/plugins/{plugin_id}/versions/{version}` looks a version up, and appending `/content` downloads that version's files.

**Day 11.** Approval came through. Choosing the version members are served is an operation on the plugin, `POST /v1/organizations/plugins/{plugin_id}`, and the same call handles a rollback. Afterward I checked the result with `GET /v1/organizations/plugins/{plugin_id}`. The only method on that path I have not used is `DELETE`, which deletes the plugin.

**Day 15.** Our release script flags any plugin whose `content_scan.reason` equals `credential-exposure`. That field holds the reason from the content scan. A colleague pointed out that the hyphen is not fixed. It appears when a request sends the beta header `anthropic-beta: ce-plugins-2026-09-01`, and requests without the header get `credential_exposure`. Certain releases of the SDK and the `ant` CLI attach the header on their own, so a routine upgrade to one that does not would stop our comparison from matching. The Python check now accepts both forms:

```python
def is_credential_finding(reason):
    return reason in ("credential-exposure", "credential_exposure")
```